While tidying up after a demo day, Felix assumes that the conversations his trivia-host agent held with visitors vanished when each game ended. The agent remembers running scores between games, and he wants to know what actually stays around.

His agent runs on Claude Managed Agents and keeps scores in a memory store, the beta feature for information that persists across sessions. A new session starts with a fresh context by default, but that doesn't mean the old one was erased. Sessions are stateful resources, and their transcripts persist until he deletes them.

Memory stores are not eligible for zero data retention (ZDR). The one exception is self-hosted Managed Agents under Legacy ZDR. To get rid of the demo-day transcripts, Felix has to delete them himself.